A wilderness first-aid course stores every tutor answer with an "answered by" column, so instructors can compare quality between models. The tutor runs on Claude Fable 5.2 (`claude-fable-5-2`) with a second model as backup, and the column currently always holds the requested model.

With the Claude API's beta `fallbacks` parameter, which re-runs a policy-declined request on a fallback model, the TypeScript pattern has two steps. First look in `response.usage.iterations` for a `fallback_message` entry, the served-by signal. Then read `response.model`, but only if the response isn't a refusal.

```typescript
const fallbackRan = (response.usage.iterations ?? []).some(
  (entry) => entry.type === "fallback_message",
);
if (fallbackRan && response.stop_reason !== "refusal") {
  console.log(`Served by ${response.model}`);
}
```

The second condition matters because the fallback model can itself refuse; without it the column would credit a model that gave no answer. This check also catches sticky turns, which carry no `fallback` content block.